**C# dev here. Thinking is enabled, and I sized `MaxTokens` to the summary length I expect. Is thinking budgeted separately?**

No, it shares the limit. On an on-demand compaction request, the Claude API beta call that returns a conversation summary in place of a reply (header `compact-2026-09-04`), `max_tokens` caps the whole call, including any thinking that comes before the summary. A call that reaches the cap returns no summary, so a value sized to the summary text alone can leave you with nothing.

The parameter is `MaxTokens` in C# and Go, and `maxTokens` in Java and PHP. On Claude Opus 5.6, which writes long summaries, set it to at least 16,000. Check that the stop reason is `"compaction"` before you replace your history.